`kubectl port-forward` with `--address 127.0.0.1` brings port 8400 of a self-hosted Claude Managed Agents server on Kubernetes to your machine. The names below are those of a new install.

```bash
kubectl -n cma-server port-forward --address 127.0.0.1 svc/cma-server 8400:8400
```

The `--address 127.0.0.1` flag makes the command fail when another program already holds the port. If that happens, free the port and rerun the command before going on, since that program could read the keys you send there. Reach the server at `127.0.0.1`, not `localhost`.